An e-scooter operator's dashboard groups Claude usage by city. After a project was relabeled from Lyon to Lille at noon, that evening's figures still put some afternoon usage under Lyon and left some with no city at all. The developer suspects that the update failed.

The likelier cause is report timing. A change to a project tag can take some hours to reach reports. Until it does, reports can show later usage under the previous value or under no value, and they usually correct this within 1 or 2 days.

To check the change itself, read the project's tags through the Claude Admin API (project tags are in beta, header `ce-project-tags-2026-10-09`):

```
GET https://api.anthropic.com/v1/organizations/apps/projects/{claude_project_id}/tags
```

The dashboard should treat figures near a recent tag change as provisional and pull them again a day or two later.